A customer-email triage job on Azure Functions fetches its managed identity token without trouble, but swapping that token for Claude API access fails. The response is a `401` `authentication_error` with the message `Authentication failed` and nothing more. The developer tried requesting a new token, hoping for a shorter-lived one.

A likely cause is the lifetime limit on the federation issuer, the Anthropic record that Workload Identity Federation keeps for the Entra tenant. Its `max_jwt_lifetime_seconds` defaults to 1 hour. Azure, however, issues managed identity tokens with as much as 24 hours between `iat` and `exp`, so the default rejects them.

The Azure side cannot fix this: Azure caches each resource's token for that window and provides no means of forcing an early refresh. Managed identity workloads therefore need this value on the issuer:

```json
"max_jwt_lifetime_seconds": 86400
```